**Q: A colleague told me that if my skill won't trigger, I can just ask Claude when it would use it. Is that a real debugging method?**

Yes, your colleague is describing the approach that Anthropic's "The Complete Guide to Building Skills for Claude" suggests for a skill that doesn't trigger, meaning one that never loads automatically. The question to ask Claude is "When would you use the [skill name] skill?", with your skill's name filled in.

According to the guide, Claude will quote the description back, that is, the text of the `description` field in the skill's SKILL.md frontmatter. Read what comes back, identify what is missing, and adjust the description on that basis.